**Tool search as a latency lever**

Tool search on the Claude API works with deferred tool definitions, which stay out of the model's context until the model loads the ones it needs. The benefit is fewer input tokens to read. The risk is an added call or added tokens elsewhere, so an eval decides whether to keep it. Since adopting it edits `tools`, the change is made between conversations.